Priya is the only marketer at a twelve-person software company. This week her list includes poor search traffic, trial users who quit after signing up, and a pitch document for a large prospect. She wonders whether one tool can help her think through all three.

Poptin's Marketing Brain - SaaS, eCommerce & Sales plugin, listed in the Claude marketplace, names twelve topics to explore. They are SEO (search engine optimization), content strategy, social media, growth hacks, positioning, lead generation, email automation, ecommerce CRO (conversion rate optimization), SaaS onboarding, retention, live chat and sales proposals.

Each item on Priya's list matches one or more of these. Search traffic belongs to SEO, trial users who quit belong to SaaS onboarding and retention, and the pitch document belongs to sales proposals. All three of her problems fall within the plugin's stated coverage.